**From a sentence to structured arguments: what Claude filled in and why the schema allowed it**

Anthropic's "Build a tool-using agent" tutorial moves from one tool call to a production-ready agentic loop across five standalone programs, called rings, each introducing exactly one new concept; by the end, the SDK's tool runner abstraction has replaced the hand-written loop. The first ring, one tool and a single turn, already shows how Claude turns prose into the `input` of a tool call.

The Python program sends `claude-opus-5-6` this message: "Schedule a 30-minute sync with alice@example.com and bob@example.com on Monday, March 30, 2026 at 10am." The expected input for the `create_calendar_event` tool lines up with its JSON Schema as follows.

| Words in the message | Field | Schema | Expected value |
|---|---|---|---|
| "sync" | `title` | `{"type": "string"}` | `'Sync'` |
| "Monday, March 30, 2026 at 10am" | `start` | `{"type": "string", "format": "date-time"}` | `'2026-03-30T10:00:00'` |
| "30-minute" | `end` | `{"type": "string", "format": "date-time"}` | `'2026-03-30T10:30:00'` |
| two addresses | `attendees` | `{"type": "array", "items": {"type": "string", "format": "email"}}` | `['alice@example.com', 'bob@example.com']` |

Three details stand out. The user never stated an end time, yet `end` is mandatory, and the expected value is the start plus the stated 30 minutes. The `attendees` field is optional but filled, with one array element per address. The schema's fifth property, `recurrence`, does not appear in the expected input at all, which is valid because the top-level object marks only `title`, `start` and `end` as `required`.